**Attestation on a non-EFS user profile**

*Our intake tooling treats the attestation as a required step for every user profile. New customer on Amazon Bedrock, not taking EFS. Include it anyway for consistency?*

Leave it out. When a platform on Amazon Bedrock creates the user profile for an end customer who won't use Enterprise Frontier Safeguards (EFS), the profile is created without the attestation, so your tooling should skip that step for them. The profile itself is still required, since it identifies the end customer to Anthropic and its ID is the only identifier you send on that customer's requests. No Bedrock project is needed for them either. Any of their requests that are retained are stored and reviewed by Amazon.